**What's actually in the demos folder of Anthropic's claude-code-playground repo on GitHub?**

The `demos` directory of anthropics/claude-code-playground holds what its README calls "art-of-the-possible" demos. Each one presents a finished result together with the story of how it was made, and the stated point is to show what Claude did and how the Anthropic DevRel team prompted it. Keep the repository's own warnings in mind while you read them. The playground is not an official Anthropic product, entries come as-is with no support, and examples may break as Claude Code, the Claude API and the models change. The team asks you to treat the material as "here is what we did", not "here is what you should do".